The environment cache for Claude Code cloud sessions is a snapshot of the filesystem, taken after the setup script runs. It preserves what the script wrote to disk: installed packages, pulled Docker images, and files. Anything that was merely running is lost, including a database the script started, a `docker compose up` stack, or another background process. Start those in each session, either by asking Claude or through a SessionStart hook, which runs after Claude Code launches.